`limits.event_stream_idle_timeout` is the setting to raise while clients of self-hosted Claude Managed Agents adapt to idle stream closures. In releases after 0.16.0, an event stream closes once 10 minutes pass without an event. The client gets no error, and the turn might still be running. The lasting fix is for clients to reconnect and list past events.